**When the advertised sign-in addresses aren't the ones to use**

Fatima's authorization server publishes metadata with internal hostnames that her laptop can't reach, although public equivalents exist. The server also expects an extra value in the sign-in URL. She has been editing the browser address bar by hand on each attempt.

An MCP Inspector catalog entry, the settings for one server, can handle both. `oauth.authorizationUrl` overrides the `authorization_endpoint` that the authorization server's metadata advertises, and `oauth.tokenUrl` overrides the advertised `token_endpoint`. Fatima sets them to the public addresses.

For the extra value she uses `oauth.authorizationParams`, which adds query parameters to the authorization request. Reserved keys are dropped with a warning, so if a parameter never reaches the server she should look for that warning. None of these three fields has a default value.